**`Anthropic retired the Documents server`**

Claude Code displays `Anthropic retired the Documents server` to report that Anthropic has retired the Documents MCP (Model Context Protocol) server. Either of two actions resolves the message: uninstall the Documents plugin, or remove the Documents MCP server. The message and its fix apply in the CLI, the Desktop app and cloud sessions, since each of them wraps the same Claude Code CLI.